Would a clinic admin find the wording and patterns of an AI-built clinic app familiar? Learners in Claude Academy's "AI Fluency for Builders" course put this test to the app they rebuild with AI, taking the clinic admin as the person the interface is meant for. The lesson "Discernment for user experience" labels this check of recognizable language and patterns Clarity & Mental Model.